Repetitive administrative work drives talented educators out of teaching, and it drove one group of teachers into software engineering roles. Those former teachers went on to become the founding team of Dolly, a company whose Claude-powered platform helps UK teachers with grading, lesson content and reports. Among the founders is Owen Morgan, who serves as Dolly's CTO.